An owner who requests sales by location against last year has already named a metric, a grouping and a comparison, and asking about them again adds nothing. Only the points that remain truly unclear deserve a question, and those questions belong in a single batch instead of a drawn-out series. Infer first, ask about real ambiguity only, and ask all at once: these are the instructions that the report-builder skill in Anthropic's Small Business plugin gives Claude when it turns a description into a report spec.